A voice-driven inventory app for a hardware store queues the clerk's next sentence while Claude is still streaming its answer. The developer fires the queued sentence as soon as the first event reveals an ID, and some of those requests come back as 404 errors.

This is a timing problem with message threads, a beta on the Claude API enabled by the `message-threads-2026-08-12` header. A thread keeps the conversation server-side, and each continue request names the last response:

```json
"thread": {"type": "continue", "previous_message_id": "<previous id>"}
```

Streaming works with threads, and the `id` does arrive early, in the `message_start` event. A response that is still generating may not be continuable yet, though, so a request sent at that point can fail with a 404. Save the `id` at `message_start`, hold the queued sentence, and send it once `message_stop` has arrived.